Turning an AI conversation into a file that can be edited is the purpose claimed for the Goodnotes entry in the Claude marketplace. By the entry's own description, the conversion is instant and the result is an editable Goodnotes file. The tagline attached to this listing sums up the aim in five words: "Turn AI insights into documents".